**An inherited embeddings integration with a non-Atlas key**

You take over a Claude application whose search feature uses Voyage AI embeddings, and you learn that its API key was issued on the Voyage AI platform. Setup steps for `ai.mongodb.com` are written for model API keys from MongoDB Atlas, so this case has separate guidance. MongoDB documents how to move such an application over, in a page titled "Migrate your applications to use the Atlas Embedding and Reranking API".